**The `workspace_role` body parameter**

`workspace_role` is the only body parameter of the Claude API's Update Workspace Member endpoint, `POST /v1/organizations/workspaces/{workspace_id}/members/{user_id}`. Its type is `WorkspaceRole`, and its value is the new workspace role for the user named in the path. A complete request body that assigns the `workspace_admin` role looks like this:

```json
{
  "workspace_role": "workspace_admin"
}
```